**Declare support on the Auto-connect card**

**Declare support** is how a connector developer tells Anthropic that a listing supports Enterprise Managed Auth (Claude Team and Enterprise plans; only Verified listings get marked). In the developer portal at https://claude.ai/directory/manage:

1. Open the listing and click **Declare support** on the **Auto-connect** card.
2. Select **My server accepts ID-JAG tokens (jwt-bearer grant)**, which checks the server's metadata.
3. Under **Identity sources your server accepts**, pick **IdP-managed**, **Claude-issued**, or both.
4. Enter the setup documentation's URL in **Setup guide for admins** and save.

ID-JAG stands for Identity Assertion JWT Authorization Grant.